`ask-wise` is one of the skills in the Paycor WISE Assistant plugin for Claude. Its description says it should be used whenever the user asks an HR, payroll, benefits, time or employee-data question that should be answered from their Paycor data. Examples include a user saying "ask WISE", which refers to Paycor's AI-powered WISE Assistant, or asking to check a PTO balance.